With HubSpot Sales, a plugin in the Claude plugin marketplace, users log calls and update HubSpot records by describing what happened. The same plugin lets them review their pipeline, the set of deals in progress, to surface deals that are stalling. Its listing refers to these workflows as call logging and pipeline overview, two of the seven HubSpot sales workflows it covers.